**Q: In Claude Desktop's Code tab I keep getting little lines about "remote managed settings" in the middle of my conversation, and the wording changes. What do they each mean?**

They report on the fetch of your organization's server-managed settings. In the Code tab, the "Remote managed settings failed to load" warning shows up as a conversation line when you send a message, and a new line is added whenever the fetch state changes. Three related lines appear the same way:

- `Remote managed settings are still loading`: the session went ahead while the fetch was still running.
- `Remote managed settings did not load`: the fetch ended without an answer.
- `Remote managed settings have now loaded`: the settings arrived after one of these warnings, and the rest of the line says whether a remote policy applies.